The sidebar of the HTML artifact in the algorithmic-art skill (anthropics/skills repository) has four sections in a set order. Seed comes first and is fixed. Parameters follows and varies with the artwork. Colors is third and is both optional and variable. Actions comes last, is fixed, and holds the Regenerate, Reset and Download PNG buttons. The skill requires that the seed controls (prev, next, random, jump, display) work, and that Regenerate, Reset and Download work too.